**If I choose my main model myself in Claude Code on Bedrock, do background tasks stay on the default Sonnet?**

They move with your choice. In Claude Code on Amazon Bedrock, background tasks such as session title generation use the primary model once you select one with the `--model` flag, the `ANTHROPIC_MODEL` environment variable, or the `model` setting. For example:

```bash
export ANTHROPIC_MODEL='us.anthropic.claude-sonnet-4-6'
```

Here background tasks run on that same Sonnet 4.6 model. `ANTHROPIC_DEFAULT_MODEL` has the same effect under one condition: Claude Code must start the session on the model you set with it. To put background tasks on Haiku, set `ANTHROPIC_DEFAULT_HAIKU_MODEL` to a model ID that is available in your account.